**Q: We capped `MaxTokens` tightly in our Go service and use compaction. Does that cap need revisiting for Claude Opus 5.6?**

Yes. Compaction, which is in beta, has the model write a summary of the conversation, and Claude Opus 5.6 writes longer compaction summaries than Claude Opus 5.5. With a low output cap, a summary can be cut off or missing altogether.

A value sized for Claude Opus 5.5's summaries may therefore be too small, so leave room for the longer summary. The API may return no error when this happens, which makes it worth checking before you switch. The setting is `MaxTokens` in the Go and C# SDKs, `maxTokens` in Java and PHP, and `max_tokens` in the API request.